When Claude API output opens an XML tag and stops before closing it, the output token limit may have cut the response short. A Claude Cookbook notebook published May 8, 2024 hit this case: the legacy `claude-haiku-4-5`, given `max_tokens=4096`, was asked for five stories of at least 1000 words each in `<story_1>`, `<story_2>`, ... tags. Stories one through four came back complete, while the fifth was only begun and lacked `</story_5>`. The field that confirms such truncation is `stop_reason`, whose value was `"max_tokens"`. In the Python SDK, with `message` holding the result of `client.messages.create`:

```python
print(message.stop_reason)      # max_tokens
print(message.content[0].text)  # ends partway through <story_5>
```